**Pausing is pointless in two situations**

Delaying a reply helps only when a result is on its way and nothing else gets delayed. With no tool call running, no result can ever arrive. With a second tool call in the same Claude response, a pause would hold back that tool's first result, because one message answers every call of a response. An application using async tools on the Claude Messages API therefore holds a `wait` call, leaving it unanswered, only if something is running and the response calls no other tool. All other `wait` calls go unheld.